**Q: I'm new to all this, so bear with me. My understanding is that the Questrade plugin for Claude lets me just talk about my account in plain English instead of learning commands. Have I got that right?**

You have. According to its listing in the Claude marketplace, the Questrade MCP server, which is the piece that connects Claude to a Questrade brokerage account, gives Claude "a natural-language interface" to that account. The listing describes three things you can do "all through conversation": read your portfolio, get live market data, and discuss potential trades. The server comes with named tools such as `get_portfolio` and `get_quotes`, but the interface that the listing describes for you is ordinary conversation with Claude.